**Staging or production for a prompt caching test? The Claude API request I want to replay includes a tool that issues refunds.**

Use a scratch environment, not production. The test you describe is a cache probe: one representative request sent twice, byte-identical, with `cache_read_input_tokens` checked on the second response. Nothing about it is simulated. The probe may execute your project's tools, and a refund tool mutates state, so a run against production could issue real refunds. Whenever the probed request's tools change state, point the script at a scratch environment. Keep the request itself representative of real traffic so the result means something. The two calls also spend real tokens wherever they run, so get approval first.